A content manager on a Max plan lets Claude run a lengthy browser task through the afternoon. That evening she finds much less of her allowance left for chatting than usual. She had assumed that browser work was counted separately.

Usage limits apply across Claude's interfaces. Using Claude in Chrome counts against the same plan limits that apply to Claude or Claude Code, so her afternoon task drew on the same limit as her evening chats.

Browser interactions are also more compute-intensive than regular chats with Claude, and she can expect the extension to use more of her limit than conversation does. Long-running workflows add to this, because tasks can continue for extended periods and may use more of her usage allocation.